Claude Haiku 5.5 is the sole Haiku model listed for on-demand compaction on Google Cloud and Microsoft Foundry. That holds for Claude Models on Google Cloud in its Anthropic managed and Google managed forms, and for Microsoft Foundry whether hosted on Anthropic or on Azure. With the `compact-2026-09-04` beta header and the `compaction` parameter on a Messages API request, Claude Haiku 5.5 returns a summary block in place of a reply.